A 1.1x price multiplier was attached to US-only inference when Anthropic began offering it on February 5, 2026, for Claude models released after February 1, 2026. The option was part of a new feature, data residency controls, that let developers say where model inference should run. A Claude API request makes that choice through the `inference_geo` parameter.